**Predicting Claude's replies from a channel's history**

What people did earlier decides how Claude acts in a Slack channel that has no mode on record. Any mode picked in Slack but never stored stays in force. Attachment to an on-call setup ahead of Claude's first use can start the channel at `always_awake`, unless the person who attached it picks something else. Without either event, `automatic` applies. In the beta Claude Tag API, offered only to Claude Enterprise organizations, this state appears as `"reply_mode": null`, with the source `{"type": "default"}` when inherited values are included.